**Q: I'm wiring up a Zoom app with Claude and want a list of Zoom's permission scopes alongside the APIs that go with each. Does the Zoom plugin have one?**

It does. The Zoom plugin lives at `partner-built/zoom-plugin` in Anthropic's `knowledge-work-plugins` GitHub repository, and its OAuth skill carries a reference file at `skills/oauth/references/classic-scopes.md`. That file, titled "Classic OAuth Scopes", groups Zoom's classic scopes by area, such as Account, Billing, Calendar, Phone, Recording and Report. Each scope gets a short description, and most also get a list of associated APIs. For example, `recording:read` is described as "View your recordings". The file credits Zoom's developer documentation at https://developers.zoom.us/docs/integrations/oauth-scopes/ as the origin of the list.